Every request in a workspace with Enterprise Frontier Safeguards (EFS) on gets EFS, and its safety data lands in the platform's bucket. That rules the workspace out for an ineligible end customer, and for anyone the platform gives neither EFS nor zero data retention (ZDR). Such customers' Claude traffic belongs in the non-EFS workspace instead. Their requests still identify them by ID, so the platform needs a profile for each one, creating it where missing: an unmarked user profile.